**Satisfying a compliant-device policy at Microsoft 365 sign-in**

When the broker isn't available on a device, Claude Desktop switches to the browser without being asked. That matters for Claude for Government tenants whose Conditional Access policies demand a compliant or managed device, because the Microsoft 365 connector's sign-in then has to carry proof of device identity. A browser supplies it only when integrated with device identity, such as a macOS browser with Enterprise SSO integration deployed, or Edge signed in with the work account on Entra-joined Windows. The path that delivers the device-identity claim directly is brokered sign-in.